# What travels with an Anthropic SDK request: trace context and baggage

OpenTelemetry connects work across processes by passing identifiers along with each call. The component that writes them into request headers is the *propagator*. The Anthropic SDK uses whichever propagator your application registered, and that choice determines what reaches the Claude API.

*Trace context* travels in headers such as `traceparent`. When requests go out without that header, register the W3C trace context propagator with OpenTelemetry. When your HTTP client instrumentation already writes the headers, the SDK can stop writing them and keep emitting spans. This option exists in every SDK except C#. In Python:

```python
client = Anthropic(open_telemetry={"propagation": False})
```

*Baggage* is a collection of key-value pairs in the W3C `baggage` header. It accompanies every SDK request as long as the propagator writes it. An application that wants trace context alone registers only the W3C trace context propagator.

One baggage key has a defined effect: `user.id` labels the API spans of a request with your end user's ID. Choose an opaque value such as `4f2a`, because the API discards any `user.id` that contains an email address. The API also leaves `user.id` unset for organizations that have a HIPAA or FERPA data-handling restriction with Anthropic.

Context can also flow toward MCP servers, by a different route. During an MCP tool call, the SDK's tool span is the current span, and some MCP client libraries send the trace context in `_meta`. A server that reads `_meta` can attach its spans beneath the tool span. Python's `mcp` package does this from version 2.0, as does C#'s `ModelContextProtocol` package. The MCP SDKs for TypeScript, Go, Java, Ruby, and PHP do not send it on their own.